A data engineer has a graph of entities and must decide which ones deserve a full written profile and where to keep the results. The Claude Cookbook knowledge graph guide summarizes only hub nodes, picked as the three with the highest degree (number of connected edges), and attaches each result to its NetworkX node in Python:

```python
hub_nodes = [n for n, _ in sorted(G.degree(), key=lambda x: -x[1])[:3]]
for node in hub_nodes:
    profile = summarize_entity(node)
    G.nodes[node]["profile"] = profile.model_dump()
```

Here `G` is the graph, and `summarize_entity` asks `claude-sonnet-5-5` for a Pydantic `EntityProfile` with a summary, key facts and a time range. `model_dump()` turns that object into data stored under the node's `profile` key. In the guide's Apollo example the hubs were Apollo 11, the Apollo program and John F. Kennedy Space Center.